The resource files for the Claude Managed Agents self-hosted webhook demos sit in `webhook-demo/`, not in the parent directory, and Anthropic's claude-quickstarts README gives two reasons. Applying from the parent would create the resources of the four poller demos as well. A `claude-lock.json` in the parent would then hold the poller demos' IDs in a place their `start.sh` does not check. Both follow from how `ant apply` works: it walks the given directory, puts its lockfile beside the first directory it is run from, and finds that lockfile from any directory beneath.